Lena builds catalog tools for a museum whose team reaches Claude through Google Cloud, in the Anthropic managed setup. A bulk job that generated exhibit descriptions is done, and she wants to remove it. She is unsure where the project and workspace belong and what to use for authentication.

The job is a Message Batch. On Google Cloud (Anthropic managed), the delete request carries the project and workspace in the URL and uses a gcloud access token as the bearer token:

```bash
curl https://claude.googleapis.com/v1/projects/$ANTHROPIC_GOOGLE_CLOUD_PROJECT/locations/global/workspaces/$ANTHROPIC_GOOGLE_CLOUD_WORKSPACE_ID/invoke/v1/messages/batches/$MESSAGE_BATCH_ID \
    -X DELETE \
    -H 'anthropic-version: 2026-10-21' \
    -H "Authorization: Bearer $(gcloud auth application-default print-access-token)"
```

The location segment is `global`, and the usual `/v1/messages/batches/` path follows `/invoke`. Lena's batch qualifies because it has finished processing. A Message Batch that is still in progress must be canceled before it can be deleted.